**Removing an image after sending it to Claude**

In general there is no way to delete an image once it has been sent to Claude, and the Claude API's data retention terms describe how long it is kept. Pictures that users upload are not used by Anthropic for model training. A developer who wants to clean up old images later has one route that supports deletion: upload them first, refer to them in requests by the returned `file_id`, and remove them through the same service, which is the Files API.